Claude Cowork, according to Zapier AI Automation Engineer Larisa Cavallaro, collapsed the barrier between "having an idea" and "shipping something." She said in Anthropic's customer Q&A that the skill that matters now is not knowing how to do every step, but knowing clearly what you're trying to accomplish and directing toward that outcome. Cavallaro qualified this by noting that execution is still real work, though the ceiling on what one person can ship had moved dramatically.